**Q: I want to silence my Managed Agents cron deployment for a week. My understanding is that pausing won't kill a session that's already running, and that I can still kick off a run by hand. Correct?**

Both points are correct, according to the Sentry triage quickstart in anthropics/claude-quickstarts. `pause` stops only future scheduled triggers: in-flight sessions keep running, and manual runs still work while the deployment is paused. When you `unpause`, the schedule resumes from the next occurrence, and the runs missed during the pause are not backfilled. Avoid `archive` for a temporary break, because `archive` is terminal.